URLs that appear in the results of custom tools may be fetched by a Claude Managed Agents agent's web_fetch tool, and by default the results of all custom tools count. A Terraform configuration can narrow this to "none", or name tools in an `only` or `except` list, provided each named tool is a custom tool in the same `tools` array. The Anthropic Terraform provider exposes this setting in its `anthropic_beta_agent` resource as `web_fetch.url_sources.client_tool_results`. Here `my_tool` is a placeholder for a custom tool whose results are left out:

```terraform
client_tool_results = {
  except = { tools = [{ name = "my_tool" }] }
}
```